The finance officer of a pension scheme is preparing for a trustee meeting. The trustees want to know what the bond holdings are worth, when the cash arrives and what happens under different interest rate scenarios.

One command in the LSEG Financial Analytics Plugin, a partner-built plugin in Anthropic's `anthropics/financial-services` repository, matches these requests:

```
/review-fi-portfolio
```

It reviews a fixed income portfolio with pricing, cashflows and scenario analysis. The plugin's `fixed-income-portfolio` skill provides the domain knowledge behind it, covering portfolio analytics, key rate duration (sensitivity to rates at particular maturities), cashflow analysis and scenario testing. Pricing gives the trustees their valuation, cashflows give them timing, and scenario analysis gives them the what-if cases. The officer needs valid credentials for the LSEG MCP Server and LSEG data entitlements for the relevant product offerings.